**Changelog of the MCP Filesystems Working Group charter**

The charter of the Model Context Protocol (MCP) Filesystems Working Group records three dated entries. The initial charter was dated 2026-08-24. On 2026-09-10 the scope was broadened to filesystem semantics. On 2026-10-27 three topics were added to the resource scope: search, bulk reads and typed errors.